Data freshness in the Usage and Cost Analytics API matters when comparing one week of Claude Enterprise spend with another. Cost reported for recent days can still change, and the final day of the requested range might be partial. To exclude that day, move `starting_at` and `ending_at` back by 1 day each, which keeps the window at 14 days. This Python SDK call shifts a June 9 to June 23, 2026 range one day earlier:

```python
import anthropic

client = anthropic.Anthropic()

cost_rows = client.beta.organization.analytics.cost.list(
    starting_at="2026-06-08T00:00:00Z",
    ending_at="2026-06-22T00:00:00Z",
    time_bucket_width="1d",
    actor_types=["user_actor"],
    group_by=["actor"],
    limit=1000,
)
```